A developer adding Claude Fable 5.2 to a spreadsheet-based financial modeling product assumes that the best answers require turning the model's reasoning up as far as it goes. Before the first test, she asks what setting to begin with.

The control is the effort parameter, which sets thinking depth. Thinking itself can't be switched off on Claude Fable 5.2, because adaptive thinking is always on. The model supports all five effort levels: `low`, `medium`, `high`, `xhigh` and `max`.

The recommended starting point is `high`, because most of Claude Fable 5.2's gain in capability is already present at that level. It is also the API default, so a request that doesn't set effort runs at `high`. She can run her first evaluations at the default, then move to `xhigh` for her hardest long-running agentic work if she measures a gain there.